An instructional coach wants to post a rough sketch of a math check in a discussion about Anthropic's k12-teacher-skills project. He means only to illustrate a point and does not want the sketch treated as work handed over under license.

The k12-teacher-skills Individual Contributor License Agreement (CLA), version 2.2, gives him a way to do that. It defines "submitted" as any form of electronic, verbal, or written communication sent to Anthropic or its representatives. That includes, but is not limited to, electronic mailing lists, source code control systems, and issue tracking systems managed by or on behalf of Anthropic for discussing and improving the Work, meaning the products Anthropic owns or manages. The definition excludes communication that is conspicuously marked or otherwise designated in writing as "Not a Contribution." The coach can place those words prominently on his post.